A small Ruby app logs greenhouse sensor readings that growers dictate by phone. The developer sends the transcripts to Claude, digs through a loose hash in reply, and can never be sure which keys to treat as mandatory.

Structured outputs on the Claude API make a response follow a JSON schema, and the Anthropic Ruby SDK lets a class define that schema. The class inherits from `Anthropic::BaseModel`, and every field is declared with either `required` or `optional`, followed by a name and a type:

```ruby
class Reading < Anthropic::BaseModel
  required :value, Float
  optional :note, String
end
```

The line `required :value, Float` marks the numeric reading as mandatory, and `optional :note, String` declares a remark that a grower may not have made. To use the model, the developer passes `output_config: { format: Reading }` to `client.messages.create` and reads the result from `message.parsed_output`.